Launch Planner is an Asana AI Teammate that takes on the coordination layer of cross-functional launches by living inside the workflow. It monitors progress across workstreams, flags dependencies, reports on status and proactively surfaces what needs attention. Arnab Bose, Chief Product Officer at Asana, said the human program manager goes from spending hours stitching together spreadsheets to reviewing a structured summary and making decisions.